**Q: My report already has my numbers in it. Why does report-pack add a "pulse" on top, and what's in it?**

The pulse supplies context. In Step 2 of the report-pack skill in Anthropic's Small Business plugin, after the pack has run, Claude invokes the `business-pulse` skill for the same period the pack covered. It returns cash, the sales trend, the pipeline, a watch list, and the one thing needing attention. The skill treats this snapshot as context rather than a second report. Its purpose is to answer the question that, according to the skill, a report pack always raises: "the numbers moved, but is the business fine?"